A contractor setting up a link between Claude and a client's internal booking server asks which parts he must do himself, and where the secret value for the connection ends up.

With the `/create-docker-mcp-tunnel` command from Anthropic's mcp-tunnels plugin, two steps belong to him, and both happen in the Claude Console. First, he creates the MCP tunnel there and copies its domain. Later, once the command has generated certificates, he uploads `ca.crt`, the certificate of the tunnel's certificate authority (CA), to register that CA. After the upload, the tunnel goes Active.

The tunnel's token is handled differently from the domain. It stays out of the chat and goes into a locked-down `.env` file that is gitignored, meaning Git is told to leave it out. These Console steps are the parts only he can do, and the command walks him through them.